**Do reasoning tokens count toward an agent's loop allowance?**

Yes. Tokens spent on thinking reduce the running countdown just as tool calls, tool results and final text do. One visible consequence on Claude Opus 5.5 and other supported models is that the amount of thinking is scaled down as fewer tokens remain, when adaptive thinking (the mode in which Claude decides how much to think) is in use. The countdown belongs to task budgets, the beta Claude Messages API feature configured through `output_config.task_budget` and switched on with the `task-budgets-2026-03-13` header.